**`FilesystemPathEntry` in srt**

`FilesystemPathEntry[]` is the type of the four filesystem lists in `SandboxRuntimeConfig`, for code that embeds Anthropic Sandbox Runtime (srt) as a library. It equals `(string | { path: string; literal: true })[]`, and `getConfig()` gives entries back in the form they were given. Code that reads an entry as a string stops compiling, and the expression below yields its path. One change raises no compile error: a list joined into text prints `[object Object]` for a marked entry.

```ts
typeof entry === 'string' ? entry : entry.path
```